**The denylist form of `mcp_toolset`**

An `mcp_toolset` acts as a denylist when it has no `default_config` and its `configs` entries set `enabled` to `false`. In Claude Managed Agents (beta), this switches off the named tools of a Model Context Protocol (MCP) server and leaves the rest enabled.

```json
{
  "type": "mcp_toolset",
  "mcp_server_name": "github",
  "configs": [{ "name": "delete_repository", "enabled": false }]
}
```

Here `delete_repository` is the only tool disabled on the `github` server.